A flat held-out set alongside a healthy train gain is the symptom of an eval split selected by low baseline score. It shows up in a hillclimb, the round-by-round improvement of a Claude API prompt or configuration, when train was filled with the worst-scoring cases. Those cases rebound by chance (regression to the mean), and the fixes target the tail. The train number rises while the held-out test cases, which were not chosen that way, stay where they were.